**Q: A single long chat produced dozens of mismatch entries. Should on-call get paged for each one?**

No. Page on the first `prefix_binding_mismatch` entry in a conversation and disregard the tally. On Claude API models with preserved thinking, such as Claude Haiku 5.5, that entry means content sent before a thinking block was changed, so the block no longer matches its conversation. One edit to an earlier turn invalidates all the thinking after it, and the same stale block fails again on each later request that replays it. A count therefore overstates the damage. The first entry per conversation tells you what matters in production: that this conversation broke, and at which turn.